Suggest Patches is the option of the Claude Security plugin for Claude Code (in beta) that turns confirmed vulnerability findings into patches. An adversarial panel reviews each patch. The output is a `.patch` file, which Claude can apply and use to open a pull request.